**Does Claude Code do anything on its own if I walk away from a really long terminal session for a while?**

Yes. Claude Code has an idle compaction feature in the terminal (the CLI). If you leave a long conversation idle, Claude Code compacts it, meaning it summarizes the conversation, before the prompt cache runs out. The purpose is to spare your next message from reprocessing the entire conversation when you come back. The feature applies once a conversation reaches 200K tokens or more and has sat idle for about 54 minutes, and Claude Code prints a line starting with "Compacted while idle" so you can see that it happened.